`System` and `Tools` in the C# and Go SDKs, `system_` in Ruby, and `system` and `tools` elsewhere name the Messages API fields for the system prompt and the tool definitions. When a step in your migration to Claude Opus 5.6 alters either field, apply that step in new conversations. Applying it to a conversation that is already running is possible, but you might need to drop the failing blocks.